A freelance developer has been hired to put video meetings inside a yoga studio's Android app. Before writing code, she wants a checklist of every setting the project will need, so she can ask the studio owner for them in one message.

The Zoom plugin, a Claude plugin in the `partner-built` folder of Anthropic's knowledge-work-plugins GitHub repository, has such a list. Its Android Meeting SDK reference names six environment variables:

```
ZOOM_SDK_KEY
ZOOM_SDK_SECRET
ZOOM_MEETING_NUMBER
ZOOM_MEETING_PASSWORD
ZOOM_ROLE
ZOOM_ZAK
```

The key is the SDK signing identity and the secret is the server-side signing secret. The number and password are the meeting's identifier and passcode. The role marks attendee or host, and `ZOOM_ZAK` is the host authorization token. The file is `partner-built/zoom-plugin/skills/meeting-sdk/android/references/environment-variables.md`.